**Legacy memory experience in Claude**

The legacy memory experience is the older version of Claude's memory from chats, still used by a small number of people. Its signs are a Memory entry under Settings > Capabilities, or a "Generate memory from chat history" setting in the updated Settings layout. People on this version can bring memory over from other AI providers through Claude's built-in import flow on the web and Claude Desktop. Enterprise plans are the exception: memory imports aren't currently available to Enterprise organizations on the legacy experience. Importing is an experimental feature.